**Q: I heard Anthropic killed workspace API keys when the new key types came out. Do we have to rip ours out?**

You heard wrong. When the Claude Console added personal keys and service account keys on August 27, 2026, workspace API keys remained supported as a legacy option.

The reason to consider the newer types is oversight. A personal key acts as the user who made it, and a service account key acts as a service account, each with that account's permissions. Because every such key maps to one account, organization admins can more easily track usage for each account and ensure that key usage is legitimate. The keys also end with their owner: a personal key stops when the user leaves the organization, and a service account key stops when the account is archived.